# Worked example: removing the prompt for a plugin's MCP server

An administrator running Claude Desktop v6.28899.2 (2026-11-19) wants a plugin's MCP server, one that Claude Code runs, to stop prompting users, including in scheduled Cowork tasks.

**Step 1: set `allow`.** This release let `allow` remove the prompt when it was set in `managedMcpServers[].toolPolicy` within a `policy-only` entry, or in `orgPluginSettings[].tools[].permission`. It worked only in Chat and in Cowork's Manually approve mode, scheduled tasks included, and only for a plugin from `allowedPluginMarketplaces`.

**Step 2: check the reach.** The server's exact name was required, and the `allow` then covered that name in every such plugin. A `"*"` tool entry included write tools. A wildcard `ask` or `blocked` outranked it. Any `allow` already in place became active on update.

**Step 3: the prompt persists.** Suppose this organization sets `deniedPluginMcpServers`. With that key or `allowedPluginMcpServers` set, or with `isLocalDevMcpEnabled` at `false`, a computer's own Claude Code managed settings had to contain no MCP server settings and had to include:

```json
{
  "parentSettingsBehavior": "merge"
}
```

The prompt also remained in tasks that were running when those two lists changed, and while a served change to them, or a served policy not allowing the tool, awaited a relaunch.

**Step 4: don't count on users' approvals.** A person's "Allow for all tasks" on a tool of a plugin's remote MCP server that Claude Code runs did not extend to scheduled Cowork tasks if `mcpScheduledTaskApprovalLifetimeDays` had any value, even 0. Unset, it did extend to them, unless `mcpPersistentAlwaysAllowEnabled` was `false`. Approvals given while the lifetime key was set stayed excluded after it was unset.